# Decision guide: channel, direct message or panel in Claude Tag?

Claude Tag (beta, Team and Enterprise plans) lets you work with Claude in Slack in three places. They differ in who sees the conversation, whose tools Claude uses and who pays.

**Tag @Claude in a channel when the task belongs to the team.** Claude works through the task in the thread, and everyone in the channel can see the whole exchange. All channel members share the same Claude, so a colleague can redirect it or continue from where it left off. Here Claude acts under your organization's identity, with the tools and access an admin set up for that channel. The organization is billed for the work.

**Send @Claude a direct message when you want a private conversation.** Claude then has the capabilities you have enabled in your own Claude account, such as web search and your connected tools. Direct messages are billed to your own Claude account.

**Open the AI assistant panel when you want Claude beside whatever you are doing in Slack.** Clicking the Claude icon in Slack's AI assistant header opens the panel on the right side of the window, and it works from anywhere in the app. Like a direct message, the panel draws on the capabilities of your own Claude account.

Two questions settle most cases:

- *Does the task need a tool that you connected in your own Claude account?* Use a direct message or the panel.
- *Does it need access that an admin configured for a channel, or should teammates be able to steer it?* Tag @Claude in that channel.